**The pre-shipping checklist for local MCP servers, annotated**

The security reference of the `build-mcpb` skill, found in the `mcp-server-dev` plugin of Anthropic's `anthropics/claude-plugins-official` repository, closes with six checks to pass before a local MCP server ships.

1. **Every path parameter goes through a containment check.** The path is resolved and confirmed to be inside its root.

2. **No `exec()` or `shell=True`.** User input must never pass through a shell. The safe form is `execFile("git", ["log", branch])`, whereas handing `exec` the interpolated string `git log ${branch}` is called catastrophic. A CLI wrapper builds its argv as an array and checks any accepted flags against an allowlist.

3. **Write and delete are split from read tools, with annotations set.** Most workflows need only reads, and a read-only tool cannot be turned into data loss. In the reference's example, `list_files` and `read_file` are safe to call freely, `write_file` gets separate scrutiny, and `delete_file` might not ship at all. Read tools carry `readOnlyHint: true` and delete or overwrite tools carry `destructiveHint: true`, which hosts use to auto-approve reads and to show a confirm dialog for destructive calls. Developers who ship write or delete can also consider per-call user confirmation, through elicitation or a confirmation widget from the `build-mcp-app` skill.

4. **Size caps cover file reads, listing lengths and search results.** The reference notes that Claude may ask for a 4GB log file. Its example sets `MAX_BYTES = 1_000_000` and, for anything bigger, returns a size notice followed by the first `MAX_BYTES` bytes.

5. **Secrets are never logged or returned in tool results.**

6. **The server has been tested with adversarial inputs.** The listed cases are `../../etc/passwd`, `; rm -rf ~` and a 10GB file.